**How Claude Code resolves `${ROOMS_API_KEY}` in `.mcp.json`**

A reference such as `${ROOMS_API_KEY}` in the `env` field of `.mcp.json`, Claude Code's file for project-scope MCP servers, is a placeholder for an environment variable:

```json
"env": { "ROOMS_API_KEY": "${ROOMS_API_KEY}" }
```

When a session starts, Claude Code replaces the placeholder with the value of `ROOMS_API_KEY`, which is the API key you set in your shell. If you haven't set that variable, no key is substituted, and the MCP server gets the literal text `${ROOMS_API_KEY}` where the API key should be.